**Requiring confirmation for chosen tools in Claude Code**

Someone who wants to approve every use of a particular tool needs Claude Code to check first each time. Version 1.0.72, dated August 11, 2025, made that possible: the user picked specific tools, and Claude Code always requested confirmation to use them. The place to set this up was the `/permissions` command, and the release named the feature ask permissions.